Priya manages laptops for a county records office and is preparing a Windows rollout of Claude Desktop connected to Claude for Government. A clerk asks her whether Claude will run commands straight on his laptop when it works through a multi-step task, and whether he must set up some sandbox tool first.

Neither is the case for Cowork, the agentic workspace in Claude Desktop. Every shell command that Claude issues in Cowork runs inside a dedicated virtual machine, which the app manages on each device. Advanced file analysis in Chat relies on that same virtual machine. The clerk installs nothing for it.

Priya's job is to make sure every laptop is able to start that virtual machine. That means items such as the Virtual Machine Platform Windows feature and hardware virtualization in firmware, most of which the Cowork readiness check verifies.